# Review notes: a proposal to host agents on a shared build server

**Proposal.** A team wants to run self-hosted Claude Managed Agents with Docker Compose on a build server that also stores signing material and other teams' source trees. If the trial goes well, the team plans to leave the same setup running for production traffic.

**Finding 1: wrong machine.** The Compose stack consists of the server, its PostgreSQL database and a group of workers. Those workers start a separate sandbox container for each session, and the agent's tools execute in containers on the Docker host. The host should therefore hold nothing that needs protecting, which rules out this build server. A spare machine is the right choice.

**Finding 2: network exposure.** Traffic to the stack is plain HTTP. By default, port 8400 is published on `127.0.0.1`, the Docker host's loopback address, and nowhere else. That default has an exception: under some Docker Engine releases before 28.3.3, other machines on the host's local network can also reach the port. The reviewer asks the team to install the latest Docker Engine.

**Finding 3: no promotion to production.** Compose is a single-machine development setup. Anthropic recommends Kubernetes for production, using the two Helm charts that ship in the release.

**Finding 4: the software isn't in hand yet.** The product comes as a `.tar.gz` release archive, and the proposal doesn't say how the team will get it. The Anthropic account team handles requests for access to the download. Anyone who belongs to a Claude Console organization that already has access signs in to the Claude Console and switches to that organization.

**Outcome.** The trial is approved on a dedicated machine, for development only, with a separate Kubernetes plan for production.